# A memory distillation prompt for Claude Managed Agents

Claude Managed Agents is Anthropic's hosted runtime for stateful, tool-using agents. Anthropic's claude-cookbooks repository on GitHub holds tutorials for it, and among their example data is the file `managed_agents/example_data/memory_distill/prompts/work_request.md`. This file is an example prompt template for memory distillation, which here means reading transcript files and writing what they show into a memory directory. The template's verb for the task is "dream", and its opening reads:

```
Dream over the transcript files listed below: distill what they show into the memory directory at {mem_dir}.

<inputs>
{input_paths}
</inputs>
```

Names in curly braces are placeholders that stand for concrete values. Two of them appear in this opening. `{mem_dir}` gives the location of the memory directory, and `{input_paths}` lists the transcript files, enclosed in `<inputs>` tags.

The other two placeholders appear where the template introduces the helpers available to the agent that receives the request:

```
You have two predefined agents. "{analyzer_name}" reads one transcript and adds what it learned to memory. "{organizer_name}" tidies the whole memory once the analyzers are done.
```

These agents differ in scope and in timing. The analyzer, named through `{analyzer_name}`, handles a single transcript and contributes what it learned from that transcript to memory. The organizer, named through `{organizer_name}`, works on the memory as a whole, and its tidying waits until the analyzers have finished. Four placeholders therefore cover everything that varies in the template: where the memory lives, which transcripts to read, and what the two agents are called.